**Reading a service account's workspace membership with the Claude API**

An organization on the Claude Platform can have workspaces and service accounts, and a membership record ties one service account to one workspace. The beta organization API exposes that record through the Get Service Account Workspace Member endpoint:

```
GET /v1/organizations/workspaces/{workspace_id}/service_accounts/{service_account_id}
```

Both placeholders in the path are strings. The first, `workspace_id`, is the ID of the workspace, and the second, `service_account_id`, is the ID of the service account. Together they identify exactly one membership.

A successful call returns a `BetaServiceAccountWorkspaceMember` object. An example 200 response looks like this:

```json
{
  "created_by_actor_id": "created_by_actor_id",
  "implicit": true,
  "service_account_id": "service_account_id",
  "type": "service_account_workspace_member",
  "workspace_id": "workspace_id",
  "workspace_role": "workspace_admin"
}
```

The field most callers are after is `workspace_role`, which states the role that the service account holds in this particular workspace; in the example it is `workspace_admin`. The record also carries `workspace_id` and `service_account_id`, the same two identifiers that appear in the path, along with `created_by_actor_id`, the boolean `implicit`, and a `type` of `"service_account_workspace_member"`.

When the question is "what role does this service account have in that workspace?", this endpoint answers it in one request, provided the caller already knows both IDs.